**Q: I saw something called AMD Skills mentioned alongside Claude. Is that a separate AMD app I have to download?**

AMD Skills is listed as a plugin in the Claude marketplace, at claude.com/marketplace/plugins/amd-skills. It collects AMD's verified Agent Skills and packages them together as one plugin, so the skills arrive as a single bundle. The listing describes it in these words: "AMD's verified Agent Skills in one plugin." Those skills deal with AMD hardware and performance work, namely local AI on Ryzen AI, serving large language models on AMD Instinct GPUs, tuning inference throughput, and analyzing GPU kernel and PyTorch trace performance.